"Press Save when you're done," says the prompt for an agent that updates recipes in a restaurant's kitchen management program. The screen has a Save for the ingredient panel, a Save for the photo and a Save for the whole recipe. Claude, working through the computer use tool that lets it see screenshots and click, presses the photo one squarely in the center.

When Claude clicks a different element altogether, the likely cause is an ambiguous instruction or visually similar elements sitting close together. Two changes to the prompt address this. The first is positional wording that identifies the element by appearance and location, in the style of "the blue Submit button in the bottom-right". The second is breaking the interaction into smaller steps. Here that could mean one instruction to edit the quantities, and a separate one to press the green Save at the foot of the window.